Requests made with Claude for Foundation Models go from the app directly to the Claude API. The package is a beta Swift library that presents Claude as a server-side language model in Apple's Foundation Models framework, and apps drive it with Apple's `LanguageModelSession` type. Using Apple's types does not place Apple in the request path. Neither the prompts the app sends nor the responses Claude returns are seen by Apple.